A data analyst is building a report on how a plant responds when a vendor's defect reaches a customer. He needs to know which times get recorded, what writes them and where to find each one.

The `supplier-escape-to-alternate-source` chain in the Claude for Manufacturing plugin records three timestamps. The first, `escape_detected_at`, is written by `ncr-writeup` on `ncr.md` when containment first places parts at or past a customer. The second, `determination_made_at`, is written by `root-cause-capa` on `supplier-caused-flag.md` when the supplier-caused flag is raised. The third, `rfq_issued_at`, is written by `supplier-quote-request` on its own sourcing record when the package goes out. There are three because the chain's headline metric, time from escape to alternate-source request for quotation issued, is measured in two segments, with the middle stamp as the dividing point.